**Only my approval UI can green-light a tool call in Claude Managed Agents, right? So scripts near my API key are harmless?**

Wrong on both counts. Anthropic's TypeScript reference custom tool loop accepts the first processed `user.tool_confirmation` for a call as the decision, no matter who sent it:

```typescript
if (!states.has(event.tool_use_id)) states.set(event.tool_use_id, event.result);
```

This lets another client, or an earlier run of your process, approve a call. It also means a script that can use an API key, a Claude API access token or a self-hosted worker's cloud credentials can approve its own call. Keep those credentials out of a script's reach. Where that isn't possible, record your user's answer before sending it, and run an `ask` call (one that needs approval) only if your own record allows it.